Beta headers are Claude Platform's way of opening experimental features and new model capabilities before they become part of the standard API. Memory stores in Claude Managed Agents, which keep an agent's memory across sessions, are one such beta feature, so their requests require a beta header. The value is `managed-agents-2026-04-01` on Amazon Bedrock and `agent-memory-2026-07-22` on the Claude API, Claude Platform on AWS and Claude Models on Google Cloud (Anthropic managed).